**Prefilling on Claude 4.5 and earlier: what the feature can't be combined with**

Prefilling means ending `messages` with an `assistant` message whose text Claude continues. Claude 4.5 and earlier models accept it in the Messages API unless they're retired on the platform in use, and three limits apply:

| Condition in the request | Result |
| --- | --- |
| The prefill ends with whitespace | 400 error |
| `output_config.format` is also set | 400 error |
| `thinking.type` is also set to `enabled` | No error; thinking is treated as off |

All other Claude models return a 400 error for any prefill.